A community radio station plans its weekly schedule with a Python script that can call several Claude models, some recent and one quite old. The developer wants each to reason before answering and needs to know which request shape goes where.

The Claude API calls this extended thinking, and it has two forms. Adaptive thinking is recommended on Fable / Mythos 5/5.1/5.2, Opus 4.6+ and Sonnet 4.6+. On Claude Haiku 5.5 it is the only mode and is on by default. Older models take a token budget instead, which must be at least 1024 and less than `max_tokens`.

```python
# Fable / Mythos 5/5.1/5.2, Opus 4.6+, Sonnet 4.6+, Claude Haiku 5.5
thinking = {"type": "adaptive"}

# older models, with max_tokens=16000
thinking = {"type": "enabled", "budget_tokens": 8000}
```

The chosen value is passed as `thinking=thinking` in `client.messages.create()`.